An OAuth library at a calendar scheduling startup attaches a refresh token to every response by default. A developer extending the token endpoint to serve customers' AI agents plans to leave that default on, reasoning that long-running agents need some way to stay signed in.

For agents in Claude Managed Agents, the refresh token should be left out. These agents get access through workload authorization grants (beta, available by request): short-lived JWTs that Anthropic sends to the token endpoint to identify an agent and its organization. When an access token needs renewal, Anthropic signs a new grant. The developer turns refresh tokens off for these requests and returns a bearer access token with `expires_in`, which tells Anthropic enough to renew before expiry. Each new grant gets verified before a token is issued.